The `description` and `rubric` fields of a `user.define_outcome` event in Claude Managed Agents (beta) address different readers. The `description` tells the writer, the agent that produces the artifact, what to make. The `rubric` tells the grader, the second agent that inspects the artifact, how to check it. The event as a Python dictionary:

```python
{
    "type": "user.define_outcome",
    "description": TASK,  # read by the writer
    "rubric": {"type": "text", "content": RUBRIC},  # read by the grader
    "max_iterations": 5,
}
```